**Q: I write all my manuscripts in Word and I'm nervous about an AI changing my text. How do edits from Claude for Word show up?**

They arrive as tracked revisions, and you accept, reject, or adjust them. Claude for Word is Anthropic's product for drafting and revising without leaving Word, with Claude working inside the document itself. For academic writing, Anthropic says it helps structure arguments, tighten methodology sections, and give feedback on grant proposals or manuscripts. Anthropic lists Claude for Word among its products and programs that support higher education.